**The GitKraken Plugin for Claude: Answering from Project Records**

A question about software work often depends on information that no single file contains. The identity of the last person to change some code is recorded in Git history, and the list of tasks assigned to a developer is kept in an issue tracker, the system where a team records its work items. The GitKraken plugin, listed in the Claude plugin marketplace, connects Claude to records of this kind.

Four kinds of context are covered: commits, branches, pull requests and issues. The marketplace listing calls this the user's "real Git and project management context," and it extends across every repository the user works in.

The listing explains the plugin's purpose through a contrast. In its words, when a user asks the agent a question about their work, "it answers from what's actually in your history and your trackers, not what it can guess from the open file." The currently open file is replaced as the basis for an answer by the actual Git history and the user's issue trackers.

Underneath the plugin is the GitKraken MCP server, the component that powers it. With the server behind it, the plugin gives Claude access to cross-platform Git data. The listing names three activities that this access supports without the user switching tools: querying project status, reviewing history and tracking work items.